**Q: When converting to ASM with the instrument-data-to-allotrope skill, derived numbers go in a different place from what the instrument read directly. Have I got that right?**

You have. The skill, part of the bio-research plugin in Anthropic's anthropics/knowledge-work-plugins repository, marks this rule as important: raw measurements must be separated from calculated or derived values in Allotrope Simple Model (ASM) output. Raw data, meaning direct instrument readings, goes in `measurement-document`. Calculated data, meaning derived values, goes in `calculated-data-aggregate-document`. A concentration that a spectrophotometer derives from absorbance, for example, counts as calculated and belongs in `calculated-data-aggregate-document`. For detailed guidance on telling raw from calculated, the skill points to `references/field_classification_guide.md`.